An HVAC company owner asks how the business is doing while one of his connected tools happens to be failing. He doesn't want a string of permission prompts, a made-up figure or an error message at the top. The business-pulse skill in Anthropic's small-business plugin sets three rules for this. Once the skill is invoked, Claude does not ask permission before pulling data, since asking "should I check QuickBooks?" defeats the whole point. It does not invent or estimate numbers: a source that returned nothing is marked "n/a" explicitly, and gaps are never filled with guesswork. It also does not surface connector errors mid-pulse. Those are logged to the appendix, so the one-page pulse leads with what was delivered.